A customer of a camping-gear rental service asks which tent suits a windy coast and gets nothing back. It happens only in very long chats, at the moment the older messages are condensed. The Python backend uses threshold compaction (beta, Claude Messages API) with `pause_after_compaction`, which stops the request at the `compaction` block so recent turns can be reinserted. The answer requires a second call:

```python
if compaction_block is not None:
    response = client.beta.messages.create(
        betas=["compact-2026-01-12"],
        model="claude-opus-5-6",
        max_tokens=16000,
        messages=messages,
        context_management={"edits": [{"type": "compact_20260112"}]},
    )
```

Here `compaction_block` is the block of type `compaction` found in the paused response. The call runs whenever that block exists. If its `content` held a summary, `messages` is the rebuilt list of block plus kept turns. If no summary was written, `messages` is still the complete, untouched history. Append this second response as the assistant turn.